Kate Hostetler, Senior Product Marketing Manager at Miro, told Anthropic that the best version of building with Claude Cowork "starts by zooming out." She described the method in two steps. First, keep each piece clean and simple. Then chain the pieces, "automating the thing that triggers the automation that triggers your deliverables." She offered this after describing two extremes she sees in teams: overbuilding, and never customizing Claude to the team.